Memory, web search and tool search follow one pattern when declared for a Claude API request in C#. The developer constructs the tool class, wraps it, and sends the request on the non-beta `client.Messages.*` path of the Anthropic C# SDK. The wrapper in every case is `ToolUnion`. The web search class below suits Claude 4.6 and later models, while older models, Vertex and Foundry deployments hosted on Azure use `WebSearchTool20250305()`.

```csharp
// Memory
Tools = [new ToolUnion(new MemoryTool20250818())]

// Web search
new ToolUnion(new WebSearchTool20260318())

// Tool search (Type is set explicitly)
new ToolUnion(new ToolSearchToolRegex20251119 { Type = ToolSearchToolRegex20251119Type.ToolSearchToolRegex20251119 })
```